**Q:** Can an on-call engineer test a telemetry destination on Claude Platform on AWS without being able to reconfigure it? I scoped the grant to our workspace ARN.

**A:** Yes, testing has its own IAM action, but fix the scope. These actions are account-scoped, so a workspace ARN has no effect on them. Use `Resource: "*"`. Under `/v1/organizations/telemetry_destinations`, the mapping is:

```text
POST              CreateAccountTelemetryDestination
GET               ListAccountTelemetryDestinations
GET    /{id}      GetAccountTelemetryDestination
POST   /{id}      UpdateAccountTelemetryDestination
DELETE /{id}      DeleteAccountTelemetryDestination
POST   /{id}/test TestAccountTelemetryDestination
```

Grant `aws-external-anthropic:TestAccountTelemetryDestination` and withhold the update action. A destination can export telemetry from every workspace in the organization, in every region, so give the create and update actions only to principals you trust with all of it. All six are CloudTrail Management (control-plane) events.